Leaving the outer `for` from within a nested `switch` is a need that every Go reader of Claude Managed Agents events runs into, since the exit conditions are discovered in switch cases. Those conditions are a terminated session, or an idle session with a stop reason other than `requires_action` (which means it is waiting on your code). With the Anthropic Go SDK's beta stream, the solution is a named loop: `events:` above it and `break events` in the cases.

```go
events:
for stream.Next() {
    switch event := stream.Current().AsAny().(type) {
    case anthropic.BetaManagedAgentsSessionStatusTerminatedEvent:
        break events
    case anthropic.BetaManagedAgentsSessionStatusIdleEvent:
        if event.StopReason.Type != "requires_action" {
            break events
        }
    }
}
if err := stream.Err(); err != nil {
    panic(err)
}
```